Whenever someone at a craft brewery's software team adds or removes a label-writing instruction pack for Claude, they are supposed to post in the team chat. People forget, and the history has holes.

The Compliance API's Activity Feed can replace the habit. The packs are Agent Skills, and while the organization's Compliance API is on, the feed records the creation and deletion of Skills and of Skill versions. Changes are captured from three routes: the Claude Console, a CLI sign-in, and a Developer API key.

Timing matters here. An operation that happens while the Compliance API is off is not recorded, and there is no way to recover it afterward, so turning it on today will not fill in last month's gaps. The team should set up the Compliance API first and retire the chat posts only after that.